**Both models must be supported in your region**

Claude Code uses a primary model plus a small/fast model for background work like generating session titles. With a regional endpoint on Google Cloud's Agent Platform (formerly Vertex AI), your chosen region has to support each of them, which is the first thing to verify when 429 errors appear. If the trouble is quota, the Google Cloud Console lets you inspect limits and ask for more. For better availability, switching to `global` is worth considering:

```bash
export CLOUD_ML_REGION=global
```